In a fleet maintenance assistant, Claude starts a diagnostics sweep and calls `wait`, and the application holds that call unanswered while the sweep runs. Then the dispatcher cancels. The developer writes a result for the sweep but overlooks the pending `wait`.

When an application ends an async tool call early on the Claude API, any `tool_use` block in the last response that has no result must be answered in the same message as the `failed` result. For a held wait call, the recommended answer is `A result arrived.`

```json
{
  "role": "user",
  "content": [
    {
      "type": "tool_result",
      "tool_use_id": "toolu_02",
      "content": "A result arrived."
    },
    {
      "type": "tool_result",
      "tool_use_id": "toolu_01",
      "content": "Job 5: This tool call was stopped before it finished. Its outcome is unknown.",
      "status": "failed"
    }
  ]
}
```

Here `toolu_02` is the wait call and `toolu_01` is the sweep, which the application also stops in its own code.